A ski-rental shop in Tyrol has a booking chat built on Claude Opus 5.6. To keep answers in German, the developer's code glues "Bitte auf Deutsch antworten" onto the customer's first message only, and she isn't confident the rule holds once tourists start typing in English.

With no explicit instruction, Claude infers the response language from the conversation. A production application should state the target language outright, and the system prompt is the most reliable place for it. In the Messages API that is the `system` parameter, and an instruction placed there stays stable across every turn.

She removes the glued-on sentence and passes this argument in each request instead:

```python
system="Always respond in German, regardless of the language the user writes in."
```

Multilingual support is always on in the Messages API, on every Claude model.